Mei uses Claude Code across a dozen repositories and likes that Claude keeps notes about her preferences. One repository is a throwaway teaching sandbox she resets for each class, and there she wants no notes saved. The `/memory` toggle is too broad, because it saves to her user settings.

Claude Code can disable auto memory for one project's local sessions. Mei adds this to the project settings file that her sessions load:

```json
{
  "autoMemoryEnabled": false
}
```

Her colleague prefers controlling such things from the shell. For local sessions, setting the environment variable `CLAUDE_CODE_DISABLE_AUTO_MEMORY=1` disables auto memory as well. The project setting targets a single project, which fits Mei's sandbox.